A nonprofit's volunteer manager sees helpers come and go before the annual online fundraiser, and she wants a script that keeps the list of people sharing the editing work up to date. Her developer looks for separate add and delete calls and finds neither. In the Zoom Events API, these people are co-editors, and the Co Editors tag has just two operations on one path, according to the reference in the partner-built Zoom plugin in Anthropic's knowledge-work-plugins repository:

```
GET   /zoom_events/events/{eventId}/coeditors   getCoEditors
PATCH /zoom_events/events/{eventId}/coeditors   coeditoractions
```

The GET request lists an event's co-editors. The single PATCH operation, `coeditoractions`, both adds and removes them. The script can read the current list with `getCoEditors` and then send a PATCH to make the change. The exact scopes for each operation should be checked on its Zoom API Hub page before implementation.